`icon` is an optional field on `managedMcpServers` entries in third-party (3P) deployments of Claude Desktop. Version v3.1623.0 (2026-10-20) added it for both remote and local MCP server entries. Its value is a PNG or JPEG image written as a base64 `data:` URI, with a limit of 4,096 characters. The app shows the image so that users can tell connectors apart.